**The keyboard hint on Claude Code's `Jump to bottom` button**

The `Jump to bottom` button, shown while you are scrolled up in Claude Code's fullscreen rendering (a research preview), carries a keyboard hint that matches what your keyboard can send. On macOS the hint suggests clicking, or `Fn+↓` to scroll, because `Ctrl+End` doesn't reach Claude Code from a Mac keyboard. Once you rebind the `scroll:bottom` action, the hint displays your own chord, whatever the platform. In a terminal too narrow for the whole label, the hint is shortened so it doesn't wrap.